**Q: I'm used to root causes that fit in two words, like "bad material." What does a candidate cause look like in the root-cause-capa skill from Claude for Manufacturing?**

Step 3 states each candidate as a chain instead of a label. The skill's own illustration runs: material lot variation → hardness above nominal → tool wear accelerated → dimension drift. Every link in that chain carries two lines of its own, For and Against, each citing the record it rests on. One For and one Against for the whole candidate is not accepted. When a link has nothing under For, it is named as the weak point of that chain, in those words, because a link with no evidence is where the reasoning is actually weak.